Enginy is both the name of a plugin in the Claude marketplace and the name of the connector bundled inside it. Under "What's included," the plugin's listing shows this connector with the note that it connects to openapi.enginy.ai. It appears alongside the plugin's skills for finding B2B prospects, writing personalized messages and analyzing campaigns.